**Deciding whether to renew across several MCP tunnel hosts**

Whether to renew a server certificate that you supplied depends on checks against the correct domain, and on Docker Compose those checks extend to every host of the Claude Enterprise MCP tunnel. Renew for the correct domain as soon as any check fails, before applying the corrected domain or ID. The names to compare come from each host's `data/tls.crt`, and this command displays them:

```bash
sudo openssl x509 -in data/tls.crt -noout -ext subjectAltName
```